As a field, `input_examples` sits alongside `name`, `description` and `input_schema` in a Claude API tool definition, and its value is an array of example input objects. In this `get_weather` tool, `location` is required and `unit` is optional, so one example includes the unit and the other omits it.

```json
{
  "name": "get_weather",
  "description": "Get the current weather for a location",
  "input_schema": {
    "type": "object",
    "properties": {"location": {"type": "string"}, "unit": {"type": "string", "enum": ["celsius", "fahrenheit"]}},
    "required": ["location"]
  },
  "input_examples": [{"location": "San Francisco, CA", "unit": "fahrenheit"}, {"location": "New York, NY"}]
}
```